`Anthropic::BedrockClient.new` in Anthropic's Ruby SDK and `Bedrock\Client::withApiKey` in its PHP SDK both create a client for Claude on Amazon Bedrock from a bearer token and a region. In each SDK the token is accepted as an API key. Ruby names its arguments `api_key:` and `aws_region:`, while PHP takes the token first and the region second, with the class coming from the `Anthropic\Bedrock` namespace.

```ruby
client = Anthropic::BedrockClient.new(
  api_key: "your-bearer-token",
  aws_region: "us-west-2"
)
```

```php
use Anthropic\Bedrock;

$client = Bedrock\Client::withApiKey('your-bearer-token', 'us-west-2');
```